Over SSH or inside tmux, Claude Code often cannot tell whether the terminal handles hyperlinks. That uncertainty doesn't stop it from drawing the footer's pull request badge, the "PR #446"-style label for a branch with an open pull request, as a link. If you want the badge displayed as ordinary text with no link, the variable to set is `FORCE_HYPERLINK`, with the value `0`.